Patient names, prescriptions and refill histories pass through the message-drafting tool of a pharmacy network, which calls Claude on Amazon Bedrock. Its architect wants Anthropic's enterprise safeguards in front of all of it and points to a health-data contract that the pharmacy signed with its cloud provider.

The safeguards are Enterprise Frontier Safeguards (EFS), in beta on Amazon Bedrock, and this traffic cannot use them. Any traffic that includes protected health information (PHI) has to stay off EFS. The contract the architect cites is a Business Associate Agreement (BAA), and holding one with the cloud provider leaves the rule unchanged.

The architect should therefore keep the refill messages out of the EFS plan. One more check matters: if the pharmacy network has a BAA with Anthropic, EFS is not currently available to the organization on Bedrock.